**Does declaring the wait tool change my system prompt? And am I billed for that?**

It can change it. The wait tool is the entry that lets Claude wait for the result of an async tool call on the Claude API:

```json
{ "type": "wait_20261101", "name": "wait" }
```

When that entry is in `tools`, the API might add a short paragraph to the system prompt. The paragraph isn't counted toward input tokens. It does take up some of the context window, so a conversation close to the limit has slightly less room. You don't author the paragraph or parse it. Text that the API adds to running results and late results is treated differently: that text does count toward input tokens.